**An installed dependency that still doesn't satisfy a Claude Code plugin**

A dependency can be present and still leave a Claude Code plugin unsatisfied. If it's switched off, turn it on; Claude Code reports this state as `Dependency "<dep>" is disabled`. If its version lies outside the plugin's declared range, move it to a version within the range; the message for that is `Requires "<dep>" <range>, installed <version>`. In either situation, uninstalling the plugin that depends on it is also a valid fix.